`Invalid proxy server token passed` is LiteLLM's wording of a `401` error that Claude Code can receive from an LLM gateway, the proxy an organization runs in front of the model provider. Any `401` naming an invalid or unrecognized token has one of two causes: the gateway didn't issue the credential, or the credential arrives in a header the gateway doesn't read. Check which Claude Code variable your kind of credential needs. If the key was revoked, regenerate it at the gateway.